Work on Claude Enterprise member spending falls into two groups, and the URL path shows which one a call belongs to. Responding to members who asked for more goes through `/v1/organizations/spend_limit_increase_requests`. Inspecting or changing the caps themselves goes through `/v1/organizations/spend_limits`. Each path holds four endpoints, giving eight in total, and together these two resources, spend limit increase requests and spend limits, form the Spend Limits API.